The webhook feature of Claude Managed Agents, currently in beta, notifies an application of major state changes so that it does not have to poll. It complements the SSE (server-sent events) stream, which carries most real-time interaction with a session, a long-running interaction with an agent. The available event families include session, vault, vault credential, agent, deployment, deployment run and environment events.